**Q: What does the org setup wizard in Claude for Government actually do? Is it just a list of links?**

It's a guided pass through what remains before your team can use Claude. The Claude for Government organization setup wizard does three things for an organization owner. First, it takes you through the remaining setup items in order. Second, it shows which of those items are already done. Third, it tells you when an item is waiting on someone else rather than on you. That last part matters because some setup is outside an owner's hands: for example, Anthropic adds the credits to the billing account that your organization draws from.